**If I launch Claude Code from `packages/frontend/`, do I lose the skills defined at the repo root? I always start at the root just in case.**

You don't need to. Claude Code loads project skills from `.claude/skills/` in the directory where you start it and in each parent directory up to the repository root. Starting in `packages/frontend/` checks:

```text
packages/frontend/.claude/skills/
packages/.claude/skills/
.claude/skills/
```

Root-level skills are therefore picked up. Startup loading runs upward only, so starting at the root actually leaves out skills in `packages/frontend/.claude/skills/` at launch. If you move a running session with `/cd`, Claude Code v2.1.246 or later adds the new directory's project skills.